Every Sunday evening, a rep who sells dental equipment sits down with a long list of clinics and tries to decide whom to visit on which day. Three appointments are already fixed, and she keeps losing track of who hasn't seen her in a while.

Badger Maps describes a feature for this in its Badger Maps (Standard) listing in the Claude marketplace: the AI Route Planner, part of Badger AI, the AI layer of its field sales platform. According to Badger Maps, Badger AI analyzes a rep's accounts and builds the entire week automatically. It prioritizes stops by three things: last visit date, follow-up status and opportunity size. The plan is built around the existing meetings in the rep's calendar, so her three fixed appointments would be what the rest of the week is arranged around. The listing sums it up as "Your optimal week, built automatically."